**`"better": "lower"` on a metric**

`"better": "lower"` marks an eval metric whose smaller values are preferable. It goes on an entry of the `metrics` list in `_state.json`, the state and report-configuration file of the `/claude-api hillclimb` loop for Claude-powered apps.

```json
"metrics": [
  {"id": "pass",      "kind": "binary", "label": "Pass"},
  {"id": "quality",   "kind": "judge"},
  {"id": "verbosity", "kind": "float",  "better": "lower"}
]
```

Only `verbosity` carries the marker in this list. The list as a whole is optional: when `_state.json` omits `metrics`, the report infers them from the union of grade keys found in the result rows.